**Observe mode doesn't keep automatic Code Reviews**

Observe mode, set with `mode: observe` in a Claude Approvals policy, makes the **Claude Approvals** check on a GitHub pull request show what the policy would decide without enforcing it. It does not leave Code Review, the Claude Ship agent for automatic pull request reviews, untouched. As with an enforced policy, automatic reviews normally stop on a pull request whose changed files are each under a directory with a policy file, unless a rule for those files names the `claude/code_review` classifier. Approvals is a public beta on Team and Enterprise plans.